The founder of an AI software startup hopes to sell to KPMG and asks herself whether an impressive product could make up for thin protections. Todd Lohr, KPMG US Vice Chair and Head of Client Technology & Innovation, ruled that out in his November 2026 interview with Anthropic: "We’re not going to make a trade-off between AI capability and trust. We expect both." He reasoned that safeguards become more important as models grow more capable, and that strong guardrails give organizations the confidence to put powerful AI to work at scale. Lohr said KPMG expects all of its vendors to make safety, security, safeguards around AI use, and alignment to KPMG's Trusted AI beliefs and programs (its framework for responsible AI) central to working together.